Concertgoers save answers from an orchestra's program-notes assistant, and a week later the reference links are dead. The backend had been passing temporary preview addresses for some notes and bare database row numbers for others.

Those values went into the required `source` field of `search_result` blocks, the Claude API content type that lets Claude cite a developer's own text. Each citation carries the source the developer provided, so whatever goes in is what the app has to display. Although the field accepts a URL or an identifier, best practice is a clear, permanent URL, with one consistent source format across the whole application:

```json
{
  "type": "search_result",
  "source": "https://example.com/program-notes/brahms-symphony-4",
  "title": "Program Note: Brahms Symphony No. 4",
  "content": [{ "type": "text", "text": "The finale is a set of variations." }],
  "citations": { "enabled": true }
}
```

Every other note should follow that same address pattern.